Diego, a mobile developer, keeps project instructions and tool settings for his coding assistant in his repository. He is adding an automated step to his pipeline and wants to know whether those files will apply in CI or be ignored.

They apply. Running the Claude Code Base Action (`anthropics/claude-code-base-action`) in a directory is equivalent to running Claude Code in that directory. Claude reads project-level configuration, such as `.claude/`, `CLAUDE.md` and `.mcp.json`, from the working directory, and the action's own setup steps run from there as well.

This cuts both ways for Diego. His configuration files are picked up when they are in the working directory, but so is any other project configuration found there. The action does not enforce trust boundaries itself, so the caller is responsible for ensuring that the working directory and the prompt are trusted.